**Why an older Claude Code install gives Opus 4.7 a 200K window on Bedrock**

A 200K default window for a Fable model, or for Opus 4.7 or later, was the normal behavior of earlier Claude Code releases on the Amazon Bedrock Invoke API. Users of those releases added `[1m]` to the model ID to get the 1M token context window. Current releases give these models 1M without any suffix. The version to check against is v2.1.287, since the 200K default applied to releases before it.